A platform engineer's provisioning script, which uses one of the organization's admin keys for Claude, stopped working overnight. Before asking around in chat, he wants to see whether anyone touched the key.

The Claude Compliance API activity feed, `GET /v1/compliance/activities`, records key changes. For admin API keys there are three types: `admin_api_key_created`, `admin_api_key_deleted` and `admin_api_key_updated`, the last covering a key that was renamed, activated or deactivated. A separate type, `api_key_created`, is logged when a new API key is created. To look for a deactivation, he filters by type:

```
GET /v1/compliance/activities?activity_types[]=admin_api_key_updated
```

Adding `admin_api_key_deleted` to the `activity_types[]` array also shows whether the key was removed.